**All of the text or only the first block: how do I code each in PHP?**

*One script of mine should output everything Claude wrote, and another only wants the opening text block. Do I need two different approaches?*

One loop covers both, and a single line separates them. A response in the Anthropic PHP SDK holds its blocks in `$message->content`, and not all of them are text, so check `$block->type` before touching `->text`. This version prints every text block:

```php
foreach ($message->content as $block) {
    if ($block->type === 'text') {
        echo $block->text;
    }
}
```

Adding `break;` after the `echo` stops at the first one:

```php
foreach ($message->content as $block) {
    if ($block->type === 'text') {
        echo $block->text;
        break;
    }
}
```

Avoid `content[0]->text` as a shortcut for the second script. It throws if a `ThinkingBlock` or `ToolUseBlock` sits in first position.